**Q: Where do commands, agents and the rest go in a Claude Code plugin? Do I need all of them?**

You don't need all of them; each of these five components is optional in the standard Claude Code plugin structure. They sit at the plugin root, alongside `.claude-plugin/` and `README.md`:

```
plugin-name/
├── .claude-plugin/
│   └── plugin.json          # Plugin metadata
├── commands/                # Slash commands (optional)
├── agents/                  # Specialized agents (optional)
├── skills/                  # Agent Skills (optional)
├── hooks/                   # Event handlers (optional)
├── .mcp.json                # External tool configuration (optional)
└── README.md                # Plugin documentation
```

Slash commands go in `commands/`, specialized agents in `agents/`, Agent Skills in `skills/` and event handlers in `hooks/`. External tool configuration is a single file, `.mcp.json`, rather than a directory.